Knitting patterns repeat themselves. In a pattern-design app, the line "k2, p2 to end" appears under the cuff, the collar and the hem of a sweater, and the designer wants only the cuff altered. The app's code edits whichever occurrence it finds first and hopes for the best.

Claude makes such edits with the `str_replace` command of the text editor tool (`str_replace_based_edit_tool`), sending the text to replace in `old_str`. The application runs the command, and a replacement should match exactly one location. When `old_str` turns up in several places, the application should answer with an error result in a user message. The example wording gives the number of matches and requests more context:

```json
{
  "type": "tool_result",
  "tool_use_id": "toolu_01A09q90qw90lq917835lq9",
  "content": "Error: Found 3 matches for replacement text. Please provide more context to make a unique match.",
  "is_error": true
}
```